**Authenticating a Lambda, EC2, ECS or EKS workload to the Claude API**

An AWS workload can reach the Claude API by trading an AWS-signed identity token for access, an approach called Workload Identity Federation. On the recommended STS path, the token must name `https://api.anthropic.com` as its audience, and it is handed to the federation credentials of the Anthropic SDK. Refreshes trigger a new STS request whenever the SDK's identity token option accepts a provider. The AWS STS operation that issues this token is `GetWebIdentityToken`.